**I wrote `system: ./prompts/researcher.txt` in my YAML for `ant`, expecting it to load the file the way `--file` does. Wrong?**

Yes, the bare path is for `ant` CLI flags that take a file path, such as `--file` on the upload command:

```bash
ant files upload --file ./report.pdf
```

To inline a file's contents into a string-valued field, whether in a stdin document or a structured flag value like `--message`, put `@` in front of the path and wrap the value in quotes:

```bash
ant beta:agents create \
  --name "Researcher" --model '{id: claude-opus-5-6}' <<'YAML'
system: "@./prompts/researcher.txt"
YAML
```

The CLI then reads the file and sends its contents as the `system` field. Agents are in beta, which explains the `beta:` prefix.